**Why does setting `compaction` give me a 400 in a conversation with async tool calls?**

The `compaction` parameter belongs to compaction on demand, and the Messages API doesn't accept it while `messages` hold a running result or a late result from an async tool call. The message contains `` `compaction` cannot be used with a running or late `tool_result` ``.

What matters is whether those results are present in `messages`, not whether work is still in progress. Waiting for your calls to finish won't clear the error, since the restriction applies even after every call has ended. Leave the parameter out of the request. If `messages` have no `compaction` block from compaction on demand, compaction at a token threshold remains available for shortening the conversation.